Three people at a gardening-advice startup file what look like three separate bugs about the company's encryption key: one from the Claude Console, one from claude.ai, and one from a provisioning script. The developer triaging them can merge the tickets if they concern the same key.

For customer-managed encryption keys (CMEK), **Verify** in the Claude Console, **Add** on claude.ai, and the Admin API's validate call all run the same check. The Claude Console labels a failure **Connection failed**. Switching from one route to another won't apply a different test, so the effort belongs on the cause, which depends on the provider holding the key: AWS KMS, Google Cloud KMS, or Azure Key Vault. On AWS KMS, for example, a wrong organization ID in the key policy fails this check whichever way it is started.